**Changing the sort order halfway through an export**

*Our export of Claude Enterprise Analytics API usage data runs to many pages. If I only switch `order_by` partway through, can I carry on with the cursor I already have? The filters stay identical.*

No. On the cost and usage endpoints, a pagination cursor, the token that marks your position in the results, belongs to the exact query that produced it. `order_by` counts as part of that query, along with `products[]`, `group_by[]`, the date range and every filter. Alter any one of them while sending the old cursor and the API answers with a 400 error. Either finish the sequence with unchanged parameters, or drop the cursor and begin again at page one with the new sort order.